Archiving a vault credential is not the same call as deleting it. Archiving means a POST to /v1/vaults/{vault_id}/credentials/{credential_id}/archive that hands back `*anthropic.BetaManagedAgentsCredential`, and the Anthropic Go SDK's beta method for it is `client.Beta.Vaults.Credentials.Archive`. Deleting means a DELETE request to /v1/vaults/{vault_id}/credentials/{credential_id} that hands back `*anthropic.BetaManagedAgentsDeletedCredential`, which is the job of `client.Beta.Vaults.Credentials.Delete`.

```go
// archiveParams is an anthropic.BetaVaultCredentialArchiveParams
archived, err := client.Beta.Vaults.Credentials.Archive(ctx, credentialID, archiveParams)

// deleteParams is an anthropic.BetaVaultCredentialDeleteParams
deleted, err := client.Beta.Vaults.Credentials.Delete(ctx, credentialID, deleteParams)
```